For months, a furniture workshop's cut-list planner has used a home-made trick: the prompt tells Claude to write its working first, and a script then chops off everything above a marker line so that carpenters see only the final list of boards.

Claude Platform has a feature for this, called thinking. With it, Claude reasons through a problem before it answers, and the developer chooses how much of that reasoning is shown. On the Claude API the reasoning arrives in `thinking` blocks and the answer in `text` blocks, so the marker-hunting script can go.

Thinking is set through the `thinking` field, and each value's effect depends on the model. With adaptive thinking, Claude thinks when the request calls for it, so a response may have no `thinking` block. If the planner adds tools, it must send thinking blocks back with tool results, whatever it shows on screen.